**The same step over a long list of items**

Applying one procedure to a long series of records is the kind of many-piece job that an agent in Claude Managed Agents (beta) can hand to a background run of many agents. So is comparing a large set of sources. Any agent that already works with other agents is also a candidate, unless the user has declined workflows or asked to keep cost down. The feature is dynamic workflows. Its price is tokens for every agent taking part, which is why `sessions.create()` should include a `budget`.